**Where should the files for our Agent Skills live? Right now they're in a shared drive folder.**

Move them into Git. An Agent Skill for Claude is a directory containing `SKILL.md` and any bundled files, so each Skill maps naturally to one Git-tracked folder.

Git storage gives an organization three things. History tracking shows how a Skill's instructions and scripts changed over time. Pull requests provide code review, which fits the rule that Skill authors should not be their own reviewers. Rollback capability lets you recover an earlier state of the directory when a change turns out badly. Keep credentials out of those folders, because a hardcoded API key, token, or password ends up exposed in Git history.